The cold-start-interview skill, which sets up the ip-legal plugin from Anthropic's claude-for-legal repository, tells Claude to capture a sub-focus for every IP area the user selects. Its sample answer is "patents — prosecution and licensing, not litigation". With that detail, later questions can skip irrelevant sub-branches as well as whole areas. The skill gives two cases: a prosecution-only patent practice doesn't need the litigation approval chain, and a brand-protection-only trademark practice doesn't need the prosecution or docketing questions.